Cut-off content is what results when elements run beyond the limits of a fixed Design page, so heights have to be worked out ahead of writing. Only two things justify a page break: the next task or section doesn't fit, or the lesson's content file, `differentiation.json`, begins a new page there. When a page ends in a writing space or grid, that element stretches to the bottom margin; headers never absorb the spare height. Claude follows this guidance under Anthropic's `k12-lesson-differentiation` skill.